**I'm the PM on a launch and need to brief design, marketing, sales and support. What layout does Anthropic's product-management plugin use for that?**

The stakeholder-update skill in that plugin (GitHub repository anthropics/knowledge-work-plugins) calls these teams cross-functional partners. It says they want three things: what is coming that affects them, what they need to prepare for, and how to give input. Its partner template has four parts:

```
What's coming:
- [Feature/launch] — [Date]. [What this means for your team].

What we need from you:
- [Specific ask] — [Context]. By [date].

Decisions made:
- [Decision] — [How it affects your team].

Open for input:
- [Topic we'd love feedback on] — [How to provide it].
```

Each ask is specific and comes with context and a date, and each decision is stated with its effect on the partner's team.